When Claude stops partway through a web search or code execution task because the server-side loop ran out of iterations, the conversation should be sent back with Claude's own paused output as the newest message. That output goes in as an assistant message with its content unmodified, and nothing follows it. An added user turn saying "Continue." is a mistake, since the `server_tool_use` block at the end of the paused content already tells the Claude API to pick up from that point. This procedure applies to responses with `stop_reason: "pause_turn"`.